**400 error after tidying up thinking blocks**

*My tool loop shortens Claude's thinking text and reconstructs the blocks before the next request, to keep the history neat. Now the Claude API gives me a 400. Related?*

Yes. If a tool loop edits or rebuilds thinking blocks before sending them back, the Claude API returns a 400 error. Thinking blocks are the `"thinking"` items in a response's content, and they need to go back unchanged. Shortening the text is an edit, and reconstructing the blocks is a rebuild.

Remove that cleanup step and append the response content as it arrived, ahead of your tool results. In the Python SDK, that is one line:

```python
messages.append({"role": "assistant", "content": response.content})
```

You can still read `block.thinking` for printing, as long as the blocks that you send back stay untouched.